**What input does an alert hook script get on a Claude Desktop SSH host?**

*Writing the notifier. Command-line args or env vars? Which user runs it?*

The event arrives as JSON on standard input. In a Claude Desktop SSH remote session, the Claude Code engine on the host runs your hook script (a command that the engine runs when an event occurs) as the SSH user. The JSON has fields such as `hook_event_name`, `session_id`, and `cwd`, so the script can tell which event fired and in which session.

Be selective about what you send onward. The `Stop` event, which fires when Claude finishes responding, also carries Claude's last message. Have the script pick out only the fields that the alert needs instead of forwarding the whole payload.